**Q: If my agent seems capable, is there any reason not to give it full decision-making power on day one? How did Curative handle this?**

Curative's best practice is to start an agent with less authority than you think it can handle. Gwen, the health insurer's provider-contracting agent on Claude, began with a human approval queue for any rate above the template, meaning its standard rate template. Curative then loosened the limits in steps and for more deterministic decisions. After that it added a rate reviewer, a second agent that decides whether a proposed rate makes sense. CEO Fred Turner still approves whatever the rate reviewer doesn't clear.